**Glossary: terms you meet when troubleshooting the Safety Cases API on Claude Platform**

*Message read.* A Safety Cases API request to read a flagged message.

*Access token for flagged messages.* The credential that message reads use on Claude Platform. When a message read returns 401, the credential is invalid, expired, or revoked, and the remedy is a new token.

*Developer API key.* The wrong credential for message reads on Claude Platform. A read sent with one comes back as a 404, so switch to an access token for flagged messages.

*`ANTHROPIC_API_KEY` and `ANTHROPIC_AUTH_TOKEN`.* Variables that may hold credentials other than the token you intend to send. When reads return 404, unset whichever holds a different credential. After a 401, unset `ANTHROPIC_AUTH_TOKEN` if an old token is still in it.

*User profile.* A message that was sent with a user profile can return a lasting 404 on Claude Platform if your credential can't read such messages.

*`anthropic-user-profile-id`.* A header that can also cause a lasting 404 on Claude Platform, when it doesn't match the message being read.

*Case bucket.* If the workspace has one, this bucket is where to look for a message's Transcript once the API can't give you the message.

*`transcripts[].object_key`.* The field in the Safety Case file that gives a Transcript's location in the Case bucket. When a message has no Transcript, your own logs take its place.

*7 days.* The period in which you respond to a Safety Case. It applies whether your investigation relied on the Transcript or on your logs.